Switch a local Claude Code session from Manual to Plan in the terminal, and the web or mobile app connected to it reflects the new permission mode. This syncing belongs to Remote Control, whose mode dropdown tracks the local session and refreshes after changes made on either side, app or terminal. The exception is Bypass permissions, which the dropdown doesn't display. It makes no difference whether a terminal, the Claude desktop app, or the VS Code extension hosts the session, since each reports changes to claude.ai as they occur.